The technical cofounder of a two-person startup opens a brand-new cloud account and runs the infrastructure deployment for the first time. It stops with a complaint about a missing parameter that she never heard of. The first CDK deploy of the Long-Horizon Coding Agent demo, kept in the archived repository anthropics/riv2025-long-horizon-coding-agent-demo, failed the same way:

```
SSM parameter /cdk-bootstrap/hnb659fds/version not found in <REGION>
```

According to the demo's LEARNINGS.md, CDK must be bootstrapped for the account and region combination before the first deploy. The command takes the 12-digit AWS account number in place of `<ACCOUNT_ID>` and the target region, for example `us-east-1`, in place of `<REGION>`:

```bash
cdk bootstrap aws://<ACCOUNT_ID>/<REGION>
```

With that done, she can run the deploy again.